**Q: What exactly would we miss by sticking with the claude.ai audit log export and never touching the Compliance API?**

Three things, since the export is significantly narrower:

1. **History.** The export's lookback window is capped.
2. **Format.** A CSV download is the only output.
3. **Content.** Chat, file, and project content is out of its reach.

The export is the feature on the Data and privacy page under Organization settings in claude.ai, where owners and primary owners download organization events.

Anthropic's Compliance API gives programmatic access to the Activity Feed, and for Claude Enterprise organizations it can also read claude.ai chats, files, and projects with a Compliance Access Key. Given those limits on the export, standardize on the Compliance API for anything ongoing and programmatic.